**A guard that blocked the wrong caller**

Priya wrote a Claude Code mod whose `settings.read` hook, the hook that answers requests for settings, turns some requests away with `{ deny: reason }`. She wrote the refusal too broadly. Now the values her hook should supply never apply, and the debug log shows `settings.read: refused to the engine` with a reason in parentheses. Searching her code turns up that exact reason string.

Because the reason is in her code, her own hook refused Claude Code's request for settings, and Claude Code discarded every hook's value as a result. The fix is in that hook. `next.origin` shows whether Claude Code is the one reading settings. When it shows that Claude Code is reading, the hook should return `{ value }` instead of `{ deny: reason }`. Priya changes the hook, starts a new session with `--debug`, and checks that the line is gone.